Claude Opus 4.8 (`claude-opus-4-8`) costs $5 per million input tokens and $25 per million output tokens, according to Anthropic's changelog. Input tokens are the text sent to the model, and output tokens are the text it generates. Both rates are unchanged from Claude Opus 4.7, so moving from Opus 4.7 to Opus 4.8 leaves the per-token price where it was.